An email address will never show up as the end-user identifier on a Claude API span, because the API discards such a value to protect user privacy. An opaque string like `"4f2a"` is the right kind of ID. Organizations that have a HIPAA or FERPA data-handling restriction with Anthropic get no identifier on their spans, whatever they send. Where it is allowed, the identifier travels as OpenTelemetry baggage, the key-value pairs of the request's W3C `baggage` header, under the key `user.id`.